**When does Claude Code's self-hosted runner setup ask for the environment key, and will it show on screen when I paste it?**

As of Claude Code 2.1.332, running the setup command with no arguments on macOS or Linux asks for the environment key in the terminal before Claude starts:

```bash
claude self-hosted-runner setup
```

The key is hidden as you paste it, so it isn't displayed at that prompt. Two conditions apply to this 2.1.332 change: the command is run without arguments, and the platform is macOS or Linux.